A product manager has seen integration plans fall apart late, when someone discovered that permissions were missing or that the client software couldn't do what the design assumed. For a new AI feature over Zoom data, she wants limits named up front and a small test before any large build.

The five-step workflow of `/setup-zoom-mcp`, a skill in the partner-built Zoom plugin in Anthropic's knowledge-work-plugins repository, closes with two steps that match her concern. Step 4 tells Claude to "Call out auth, scope, and client capability constraints": how access is authorized, which permissions apply, and what the client can do. Step 5 tells Claude to "End with a minimal proof-of-concept sequence." Those steps follow the earlier ones that classify the goal, identify the Zoom MCP surface, and define any separate REST API responsibilities.